Projects in Claude Cowork are the feature for organizing tasks. Claude Cowork is Anthropic's product for collaborating with Claude on shared workspaces and long-running tasks, and its users can arrange those tasks with projects. Organization is the job that projects do, while repeating a task on a schedule is handled by Cowork's recurring task scheduling.